**Q: We run Claude Code against a third-party provider. In the sandbox runtime's network allowlist, can I drop `api.anthropic.com` and list only our provider's endpoint?**

Keep both unless you change one setting. With the sandbox runtime (`@anthropic-ai/sandbox-runtime`, a beta research preview), your provider's endpoint has to be allowed, but the WebFetch domain safety check still contacts `api.anthropic.com` by default. It stops doing so only if you set `skipWebFetchPreflight: true`. The domains to consider are:

* `api.anthropic.com`, or your configured provider's endpoint (both on a third-party provider, as described)
* `claude.ai` and `platform.claude.com`, which OAuth sign-in and token refresh need

The runtime denies network access by default, so allow these before launching Claude Code.